**Enabling web fetch next to a custom tool**

*Beginner question: do Anthropic's built-in tools go in a different parameter from the ones I write? I want Claude to fetch pages and also run shell commands on my machine.*

Both go in a single `tools` array on the Claude API request. In this Python example, the server tool, which Anthropic runs, has a versioned `type`, a `name` and `max_uses`. The user-defined client tool, which your code runs, has `name`, `description` and `input_schema`.

```python
tools = [
    {"type": "web_fetch_20250910", "name": "web_fetch", "max_uses": 5},
    {
        "name": "run_command",
        "description": "Run a shell command on this computer and return its output.",
        "input_schema": {
            "type": "object",
            "properties": {
                "command": {"type": "string", "description": "The command to run"}
            },
            "required": ["command"],
        },
    },
]
```

Pass the list as `tools=tools` to `client.messages.create`.